**The "bound to a different conversation" 400 doesn't clear on retry**

The "bound to a different conversation" 400 on the Claude API reports a thinking block that was produced before the system prompt, tool list or an earlier message changed. It occurs on models with the history-editing check, such as Claude Sonnet 5.6 and Claude Fable 5.2. Retrying the same request body never clears it, so the body has to change before another attempt, for example by stripping thinking blocks. The error is not limited to message generation either: `count_tokens` can return the same 400.